The Clinical Trial Protocol Draft Generation demo skill, a sample skill for Claude that drafts phase 2 or phase 3 trial protocols, searches for relevant FDA guidances as part of its work. It uses those guidances to determine the classification and the regulatory pathway of the new medical device or investigational drug described in the documentation it receives. This search is one of four steps that lead to the initial protocol draft.